A platform engineer already has his local tool servers listed in Claude for Desktop and has begun retyping each launch command into a new Java application. The duplication is unnecessary. The Spring AI MCP Client Boot Starter, added through the `spring-ai-starter-mcp-client` dependency from group `org.springframework.ai`, can reuse the file in which Claude for Desktop stores its Model Context Protocol (MCP) servers.

One property does it:

```properties
spring.ai.mcp.client.stdio.servers-configuration=file:PATH/TO/claude_desktop_config.json
```

He replaces `PATH/TO` with the folder holding his existing `claude_desktop_config.json` and keeps the `file:` prefix. At startup of the client application, auto-configuration reads that configuration and creates the MCP clients automatically, so he does not have to build an `McpClient` by hand.